**Q: Do I have to supply sample values before the Cookbook's synthetic test data generator will work? I assumed examples were mandatory.**

They are optional. In the Claude Cookbook's Python notebook on generating synthetic test data for prompt templates, `format_prompt_template_for_synth_evals(prompt_template, examples=None)` holds two versions of its meta-prompt, the instructions that ask Claude to write a test case. The choice comes down to an `if examples:` check. A non-empty list selects the version that includes an `<examples>` block holding your sample test cases. `None` or an empty list selects the version with no examples.

```python
format_prompt_template_for_synth_evals(prompt_template)      # no examples
format_prompt_template_for_synth_evals(prompt_template, [])  # no examples
format_prompt_template_for_synth_evals(
    prompt_template, [{"animal": "cat", "topic": "movement patterns"}]
)  # with examples
```